A hard-coded list of team names sits in a civil engineering firm's project intranet, and it goes stale whenever someone adds a team in Claude. The developer found the invite methods under `client.organization` and can't see where teams are listed.

Claude Enterprise calls them groups, and the Admin API lists them at `GET /v1/organizations/rbac_groups`. In the Python SDK the method lives under the beta namespace:

```python
client = anthropic.Anthropic()

groups = client.beta.organization.rbac_groups.list(limit=20)

for group in groups:
    print(f"{group.id}: {group.name} ({group.source_type})")
```

The results include groups managed by an identity provider, marked `scim`, alongside those created directly. The request requires an Enterprise Admin API key with the `read:rbac_groups` scope, which is separate from `read:members`; a read-only `read:org_audit` key can call it as well. Group endpoints exist only for Claude Enterprise, not for Claude Console organizations.